**`availableModels` in Claude Desktop**

`availableModels` is a model restriction in Claude Code's managed settings. Claude Desktop's Claude Code sessions, which run in the app's Code tab, enforce model restrictions such as this one the same way the terminal CLI does. Delivery is a separate matter: which managed settings reach a given Desktop session depends on where it runs. Local, cloud, SSH and Cowork sessions each have their own rules for which managed sources they read.